The privilege-log-review skill in Anthropic's claude-for-legal litigation-legal plugin tells Claude how to close a review: end with the next-steps decision tree, a set of options for what to do after the review. The tree is defined in the `## Outputs` section of CLAUDE.md, the plugin's configuration file, and Claude is to customize the options to what the skill just produced. As the skill puts it, "The tree is the output; the lawyer picks."